An analyst must build an investment proposal for a prospect he has never met. He needs every position in detail, and he needs to know which numbers to trust as printed and which were worked out.

The prospect-intake skill in Anthropic's Claude for Financial Advisors plugin produces the Analyst Handoff for him, an internal document for the firm's analyst team. It has three sections. Per-Account Line Items holds the full consolidated detail: account type and custodian, each holding with shares or units, value, cost basis, fees, statement date and restrictions. Data Quality Flags calls out illegible or partial scans, missing cost basis, stale statement dates and duplicate accounts, per account or line item. Inferred vs. Read marks computed or assumed figures as inferred and marks figures from a prior conversation as from that conversation. Everything else is read-off-file by default.